# Primary and secondary sources in the competitive-brief skill

The competitive-brief skill, part of the Marketing plugin in Anthropic's knowledge-work-plugins repository, sorts competitive intelligence by origin. Primary sources come directly from the competitor, and secondary sources come from third parties.

## Primary sources

| Source | What it shows |
|---|---|
| Website | Homepage, product pages, pricing, about page, careers |
| Blog and resource center | Content themes, publishing frequency, depth |
| Social media profiles | Messaging, engagement, content strategy |
| Product demos and free trials | UX, features, onboarding experience |
| Webinars and events | Topics, speakers, audience engagement |
| Press releases and newsroom | Announcements, partnerships, milestones |
| Job postings | Hiring signals |

The skill reads job postings as evidence of strategic priorities. Its example is a competitor hiring for a new product line or market.

## Secondary sources

| Source | Examples | What it shows |
|---|---|---|
| Review sites | G2, Capterra, TrustRadius, Product Hunt | Customer sentiment themes |
| Analyst reports | Gartner, Forrester, IDC | Market positioning and category placement |
| News coverage | TechCrunch, industry publications | Funding, partnerships, narrative |
| Community forums | Reddit, Discourse, Slack communities | User sentiment |

Three further secondary sources are listed without named examples. Social listening tracks mentions, sentiment and share of voice across social platforms. SEO tools provide keyword rankings, organic traffic estimates and content gaps. Financial filings, which apply to public companies, show revenue, growth rate and investment areas.

Social media appears on both sides. A competitor's own profiles count as primary, while social listening, which follows mentions across platforms, counts as secondary.